**Q: My financial model isn't built yet. I assume the initiating-coverage skill can put in placeholder numbers for the valuation and I'll swap in real ones later?**

A: No, the skill rules that out. In Anthropic's anthropics/financial-services repository, the instructions for Task 3 (Valuation Analysis) carry the warning "DO NOT START THIS TASK UNLESS TASK 2 IS COMPLETE". Task 2 is Financial Modeling, and the valuation depends on the model it produces; starting without it results in incomplete work. If Task 2 is not complete, the skill tells Claude to stop immediately and inform you that Task 2 must be completed first. It also instructs Claude not to attempt to proceed or to create placeholder valuations.